**My agent said it saved its design to a file. Can I get the text back from the session events?**

Yes, if it used the `write` tool. In Claude Managed Agents (beta header `managed-agents-2026-04-01`), that call is logged as an `agent.tool_use` event named `write`, and the event's input holds both the path and the content. This Python loop recovers a file called `design.md`:

```python
BETAS = ["managed-agents-2026-04-01"]
design = ""
for ev in client.beta.sessions.events.list(session.id, limit=1000, betas=BETAS):
    if (
        ev.type == "agent.tool_use"
        and ev.name == "write"
        and ev.input.get("file_path", "").endswith("design.md")
    ):
        design = ev.input["content"]
```

Don't break on the first match. The agent may have revised the file, so letting each later write overwrite `design` leaves you with the last version.